**Q: My coding agent ran `ant apply`, a plan was printed, and nothing got created. Is it broken?**

It is working as designed. In a terminal, the Anthropic CLI's `ant apply` prints its plan for your Claude Managed Agents resources and asks for confirmation. Without a terminal, as in a coding agent's shell, it prints the plan and exits. It applies changes there only with `--yes`.

That flag is your approval, not the agent's. The agent should show you the dry-run plan and add `--yes` only after you say go ahead:

```sh
ant apply --dry-run -v agents/summarizer.md
ant apply --yes agents/summarizer.md
```

Read the whole plan. It covers everything already tracked in `claude-lock.json`, the file that records resource IDs, and not just the files passed. If it would create or change something the agent didn't write, the agent should stop and ask.